When a Claude Enterprise member wants a higher spend limit, the ask starts in claude.ai rather than in code: the member selects **Request more usage**. Admins then see an item in `pending` status that awaits their action. Once it moves to `approved` or `denied` it stays there, because those two outcomes are terminal. The Spend Limits API calls this item a spend limit increase request and exposes it under `/v1/organizations/spend_limit_increase_requests`, but does not create it.